**Base URL on a non-default port, SigV4 signing. Does Claude Code put the port in the Host header?**

It does as of Claude Code 2.1.285. When a request goes to a base URL with a non-default port, the port is now included in the SigV4-signed Host header. The change applies to three providers: Bedrock, Mantle and Claude Platform on AWS. Its condition is the non-default port in the base URL, so it is relevant when you point one of those providers at an address that uses such a port.